The team behind a ticketing service for concert venues is planning a release and wants customers to be able to log in with a Claude account. The release manager asks how stable the integration is.

Signing in with Claude is a Beta Service, meaning prerelease software. Its endpoints, parameters, and behavior can change during the beta, and it might not be suitable for production use. Anthropic provides it under the customer's agreement with Anthropic, such as the Commercial Terms of Service, and the Service Specific Terms.

For the ticketing team, this means the login code may need updates while the beta lasts. That includes the code that handles ID tokens, the tokens Anthropic signs with ES256 or RS256 so an app can check they are real. The team should weigh the beta status before it makes this login part of a production launch.